**Q: Which links is Claude allowed to open with web fetch? Some of mine go through and others don't.**

Two rules in the Claude API's web fetch tool limit data exfiltration, and either may explain it.

The first concerns origin. The URL must already have appeared in a user message, a client-side tool result, or an earlier web search or web fetch result. A URL found only in Claude's own output cannot be fetched.

The second concerns content. A URL that appears to contain a credential, such as an API key or a password, is blocked unless that credential appears in the system prompt or in the text of a user message.

These rules reduce exfiltration risk without removing it, so weigh the residual risk carefully before using the tool.